**`context-1m-2025-08-07` with fallback credit: first request, retry, both, or neither?**

Neither, when your models already have a 1M-token context window. On those models the `context-1m-2025-08-07` beta has no effect, so it should be left off both the request that might be refused and the retry.

Fallback credit is the Claude API beta that returns a token on a refusal so you can retry on another model without paying to cache the conversation twice. The retry must send the same betas as the refused request, and `context-1m-2025-08-07` isn't one of the exemptions. Sending it on only one of the two requests creates a mismatch, so remove it from the original request too.